The Ubuntu update hosts `archive.ubuntu.com`, `security.ubuntu.com`, and `ports.ubuntu.com` provide security updates to the virtual machine that runs the shell commands of tasks in Claude Desktop on third-party (3P). If the firewall blocks them, tasks keep working. The virtual machine's operating system then gets updates only when a Claude Desktop update brings a new version of the virtual machine.